**`user.custom_tool_result` in Claude Managed Agents**

The `user.custom_tool_result` event returns a custom tool's output to a Claude Managed Agents session (beta `managed-agents-2026-04-01`). A custom tool is declared on the agent with `"type": "custom"` and is executed by the client. Once the agent has called it and the call is allowed, the client runs the tool and POSTs this event, with `custom_tool_use_id` identifying the call and `content` holding the output as content blocks.

```bash
curl -X POST https://api.anthropic.com/v1/sessions/$SESSION_ID/events \
  -H "Content-Type: application/json" \
  -H "x-api-key: $ANTHROPIC_API_KEY" \
  -H "anthropic-version: 2026-10-21" \
  -H "anthropic-beta: managed-agents-2026-04-01" \
  -d '{"events": [{"type": "user.custom_tool_result", "custom_tool_use_id": "sevt_abc123", "content": [{"type": "text", "text": "No linting errors found."}]}]}'
```